For tricky load questions, a bridge inspection firm's assistant gets a second opinion from another model. That setup ran without trouble until the developer moved the slow stress simulation into the background. Now even the first request of a chat, with no simulation started, returns a 400 error.

The second opinion comes from the advisor tool on the Claude Messages API, and the background simulation is an async tool. The two can be combined, on one condition. If the request has the wait tool, a running result (a `tool_result` with `status: "running"`) or a late result, the advisor's `model` must support async tools.

The wait tool alone triggers the rule, which explains the failing first request. Set the advisor's `model` to one that supports async tools.